Users of a fitness-coaching app watch their weekly training plan appear line by line as Claude Opus 5.5 streams it. Many read faster than the text arrives and end up staring at a half-finished list of exercises. The developer wonders whether speeding up generation would force a switch away from streaming.

It would not. Fast mode is compatible with streaming messages on the Messages API, and streaming is where its gain is most visible, because the user sees tokens land on screen as they are produced. Fast mode raises output tokens per second (OTPS) by up to 2.5x over standard speed, so the plan fills in more quickly once it starts.

The developer keeps the streaming request and adds `speed: "fast"`. The pause before the first token is not what improves, and fast mode is charged at premium pricing.